The build script for a custom hillclimb results page exists because the session that proposes changes reads no transcripts itself. In a hillclimb, that session improves a Claude app against an eval round by round and must not see held-out (test-split) content. The script does not shield it from leaks, however. Whatever the script embeds in the page gets read by that same session when it opens the page to check it.